# What carries over from hosted to self-hosted: web access in Claude Managed Agents

An agent that searched and read the web on the hosted Claude Managed Agents service does not keep that ability automatically on a self-hosted server. Part of its setup behaves as before, and part depends on the operator.

**Behaves as before.** The agent's own web search and web fetch restrictions. After web tools are on, these determine what the agent can read, just as they did on the hosted service.

**Depends on the operator.** The tools themselves. `web_search` looks things up and `web_fetch` reads pages, both by way of the server's inference provider, and a self-hosted server starts with both disabled.

To restore access, the operator first checks that the inference provider supports the tools that the agents need. Second, if a model gateway is in the path, its owner confirms that it forwards the two tool definitions unchanged to a provider that runs them. Third comes the settings file:

```yaml
web_tools:
  enabled: true
```

Applying the change is the fourth step.

Two risks come with the switch. A gateway that rejects the definitions causes each turn to fail for any agent with the default toolset, which is why the second step precedes the edit. And with the tools running, text from a session can leave in search queries and fetched URLs, bound for the search service that the provider uses and for the sites that an agent reads.